**Creating a memory store via the Claude API. Which route, and is there a beta header?**

Send a `POST` to `/v1/memory_stores`. Yes, the endpoint is in beta, so every request needs an `anthropic-beta` header carrying one of two accepted values: `agent-memory-2026-07-22` or `managed-agents-2026-04-01`. Either one satisfies the requirement; you don't need both.

```bash
curl https://api.anthropic.com/v1/memory_stores \
    -H 'Content-Type: application/json' \
    -H 'anthropic-version: 2026-10-21' \
    -H 'anthropic-beta: managed-agents-2026-04-01' \
    -H "Authorization: Bearer $ANTHROPIC_API_KEY" \
    -d '{"name": "project notes"}'
```

A memory store is a workspace-scoped container for agent memories that you later attach to a Managed Agents session.